**Finding the reward of a finished tau2-bench run**

There are two ways to inspect the outcome of a tau2-bench run, both shown in `TAU_BENCH_SETUP.md` from Anthropic's "Picking the Right Model" workshop. Interactive browsing uses `tau2 view`. A script can instead load the raw JSON as `d` and pick an entry from its `simulations` list:

```python
s = d['simulations'][0]
s['reward_info']['reward']
s.get('termination_reason')
```

The first lookup returns the reward, and the second returns the termination reason when one is present. The file being loaded is `data/simulations/<timestamp>_.../results.json`.